Blue text marks an input and black text marks a formula in a peer comparison spreadsheet built under this convention. The blue cells are completed before any formula is written, so every raw number is in place first. After that, calculations are added one row at a time, with a test of each before moving on. These instructions to Claude come from comps-analysis, a skill for comparable company analysis shipped in the market-researcher plugin of Anthropic's anthropics/financial-services repository on GitHub.